# Annotated manifest: `runc.yaml` for self-hosted Claude Managed Agents

This file defines the Kubernetes RuntimeClass for sandboxes that run under `runc`, the standard container runtime, on nodes that support neither gVisor nor Kata. Such sandboxes share the node's kernel, so a kernel flaw can give an agent control of the node and its pods.

```yaml
apiVersion: node.k8s.io/v1
kind: RuntimeClass
metadata:
  name: runc
handler: runc
scheduling:
  nodeSelector:
    cma.anthropic.com/sandbox-node: "true"
  tolerations:
    - key: cma.anthropic.com/sandbox-node
      operator: Equal
      value: "true"
      effect: NoSchedule
```

- **`apiVersion` and `kind`** declare a `RuntimeClass` in `node.k8s.io/v1`.
- **`metadata.name` and `handler`** take the same value, `runc`.
- **`nodeSelector`** corresponds to the label `cma.anthropic.com/sandbox-node=true`, which you put on every sandbox node.
- **`tolerations`** holds one entry. Its key, value and effect mirror the taint `cma.anthropic.com/sandbox-node=true:NoSchedule`, which every sandbox node also needs. That taint keeps other pods away, since these nodes are reserved for sandboxes and may carry no other workloads.

The `scheduling` block is required; leaving it out lets sandboxes run beside your other workloads.

You create the class yourself:

```bash
kubectl apply -f runc.yaml
```

Once the sandbox chart has been installed or updated to use the class, run a session so that a sandbox starts. Then `kubectl get runtimeclass runc` should report `runc` as the handler, and the session's pod should have the runtime class `runc` and be placed on one of your sandbox nodes.